**Authenticating a credential archive call on Google Cloud**

*First time using Claude through Google Cloud (Anthropic managed). When I archive a vault credential, is the bearer token my Anthropic API key?*

Not in Anthropic's Google Cloud example for this beta endpoint. There the bearer token is an access token printed by `gcloud auth application-default print-access-token`, inserted into the `Authorization` header through shell command substitution:

```bash
curl https://claude.googleapis.com/v1/projects/$ANTHROPIC_GOOGLE_CLOUD_PROJECT/locations/global/workspaces/$ANTHROPIC_GOOGLE_CLOUD_WORKSPACE_ID/invoke/v1/vaults/$VAULT_ID/credentials/$CREDENTIAL_ID/archive \
    -X POST \
    -H 'Content-Length: 0' \
    -H 'anthropic-version: 2026-10-21' \
    -H 'anthropic-beta: managed-agents-2026-04-01' \
    -H "Authorization: Bearer $(gcloud auth application-default print-access-token)"
```

The remaining three headers are identical to those in the `api.anthropic.com` example: `Content-Length: 0` accompanies the empty request, `anthropic-version` is `2026-10-21`, and `anthropic-beta` is `managed-agents-2026-04-01`.